Claude Code's `ultrathink` keyword raises a terminal turn to xhigh effort on supported models through the Claude API, but it cannot do so on every provider. Amazon Bedrock is one provider where typing it does not raise effort. In that situation, Anthropic's guidance is to set the effort level instead of relying on the keyword.